Noor maintains a CI pipeline for an MCP server whose booking tool displays an interactive panel. Her first design opens a browser for every check, including ones that merely confirm what data the tool returns, and the test scripts scrape values off the page.

A tool that carries a UI widget like this is an MCP App, and the MCP Inspector supports a cleaner split for an automated reviewer, whether a CI job or an agent. Every check that returns JSON goes through the Inspector's CLI, started with `mcp-inspector --cli`, and a browser is opened only to inspect the rendered widget.

In Noor's pipeline, `--app-info` reports the app's security posture as a JSON line, and a `--method tools/call` run with `--format json` returns the full result payload, neither with a browser. Only the last stage launches `mcp-inspector --web` and looks at the widget.